# How the competitive-analysis skill opens an analysis

Anthropic's GitHub repository anthropics/financial-services includes a market-researcher plugin, and one of its skills, competitive-analysis, is a set of instructions that guides Claude through building a competitive landscape deck. Its analysis workflow runs from Step 0 to Step 9: industry-defining metrics, market context, industry economics, target company profile, competitor mapping, positioning visualization, competitor deep-dives, comparative analysis, strategic context and synthesis. The first three steps describe the industry before any single company is profiled.

**Step 0** comes "before anything else." Claude is told to work out which 3-5 metrics the industry actually runs on and then to apply that set consistently to every competitor. The skill supplies a table for several industries. When an industry is missing from it, Claude is to choose the metrics that investors and operators benchmark on.

**Step 1**, market context, covers size, growth, drivers and headwinds, with sources. The skill teaches the standard through a pair of examples. It marks as correct: "Embedded payments is $80-100B in 2024, growing 20-25% CAGR (McKinsey 2024)". That line gives a dollar size, a year, a compound annual growth rate (CAGR) and a citation. It marks as wrong: "The market is large and growing rapidly".

**Step 2**, industry economics, maps how value flows, and the method depends on how the industry is structured. A vertically structured industry is described by its value chain layers and the typical margin at each. A platform or network industry is described by its ecosystem participants and the value flows between them. A fragmented industry is described by its consolidation dynamics and by how margins differ with scale.